# Status reference: who can sign in, and what they see

An OAuth app for Sign in with Claude, a beta service, moves through several states in the Claude Console. The table describes an app published for all Claude users. Apps with Linked billing, organization-only apps, invoiced organizations, and EU default workspaces follow different rules.

| State | How the app gets there | Who can sign in |
| --- | --- | --- |
| Testing | It was just created | Test users, including its creator automatically |
| **In review** | It was submitted and not approved at once | Test users |
| **Active** | Anthropic approved it | Any Claude user |
| **Not approved** | The review went against it | Test users |

The result usually arrives by email, addressed to the person who published the app. After **Not approved**, the route to another review is Anthropic support.

## A second review after going live

Some edits to a live app save immediately and return it to review: a different name, logo, or homepage, or an additional redirect URI that the domain rules don't exempt. Sign-in usually keeps working meanwhile, though users are shown the homepage's hostname where the name and logo would be.

That access has limits. The app falls back to test users alone when Anthropic declines the change, or when 14 days pass without approval, and a further edit doesn't reset the count. The same restriction applies to a homepage hostname that contains or imitates `claude` or `anthropic`, and to any change of the homepage's hostname until it is approved.